"We're on Bedrock" was all the ticket said when a fleet-maintenance company asked a contractor to build a multi-turn diagnostics chat on Claude Sonnet 5.6 that carries reasoning between turns. That phrase can mean two offerings, and they differ in preserved thinking, the feature that determines which thinking blocks from earlier turns Claude can use.

Amazon Bedrock (bedrock-runtime) lists it in the Messages API for nine models: Claude Fable 5.2 and 5.1, Claude Mythos 5.2 and 5.1, Claude Opus 5.6 and 5.5, Claude Sonnet 5.6 and 5.5, and Claude Haiku 5.5. Amazon Bedrock lists only four: Claude Fable 5.1, Claude Opus 5.5, Claude Sonnet 5.5, and Claude Haiku 5.5.

For Claude Sonnet 5.6, bedrock-runtime is the one with a listing. On Amazon Bedrock, the listed Sonnet model is Claude Sonnet 5.5. Neither offering lists preserved thinking for Managed Agents.